Getting a widget that Claude built onto an iPhone or iPad Home Screen starts with launching the Claude app once, which delivers it to the device. Next, touch and hold the Home Screen, tap "Edit" and "Add Widget," select Claude, and swipe to the entry called Widgets in the preferred size. After tapping "Add Widget," tap "Choose" on the sheet, pick the widget, and tap outside the sheet. StandBy, CarPlay, and an iPad Lock Screen can also display a small one. This procedure applies to custom widgets in Claude for iOS, in beta for Pro, Max, and Ultra plans on iOS 26.4 or iPadOS 26.4 or later.